A two-person startup has its DevExtreme screens laid out in Vue, but the components are still empty. One founder needs to work out how information gets into them and which of the library's data pieces to configure.

The devextreme-datasource skill in the Dx Devextreme plugin, made by DevExpress for Claude, helps developers configure the DevExtreme data layer. That layer includes five named pieces: DataSource, ArrayStore, LocalStore, ODataStore and CustomStore. The skill applies across Angular, React, Vue, jQuery and ASP.NET Core Controls, so the founders' Vue app is covered. It sits in the same plugin as component skills such as devextreme-datagrid, but its subject is the data layer rather than a single visual component.